Each quarter Ingrid, who runs a small online shop, opens four apps and pieces together by hand a picture of how the business is doing. It takes an evening she'd like to have back.

Claude Duet (research preview), a proactive agent, handles larger jobs like this, and they begin with a message just as small ones do. Ingrid might write, "Build me one page I can check every morning. Is the business healthy, and where should I look?" Claude Duet works out which apps to use and how much effort the job takes. Bigger results come back as files she can review and edit, such as a research brief, financial model, slide deck or dashboard. Larger tasks, like building a financial model or a deck, require more model turns and background work, so they use more of her plan's limits than a quick request.